Real requests on the Claude API may specify an output format or set a tool choice, but the call that pre-warms their prompt cache has to drop some of those options. With `max_tokens: 0`, the value that marks a pre-warm, three settings each cause an `invalid_request_error`: `output_config.format`, `tool_choice: {"type":"tool"}` and `tool_choice: {"type":"any"}`. Remove them from the pre-warm, and keep `cache_control` on the last block shared with the real request, which is the system prompt or the tool definitions.